A Claude Code session can have write access to its project directory and still be unable to modify `.mcp.json`, `.git/hooks`, `.claude/agents`, `.claude/commands`, or shell startup files at the project root. `.git/config` is also off limits until `filesystem.allowGitConfig: true` is set. When an allow and a deny overlap, `denyWrite` wins over `allowWrite`. None of this needs to be configured: these are built-in protections of the sandbox runtime, the beta research preview package `@anthropic-ai/sandbox-runtime`.